A media buyer at an agency manages ad spending for a chain of gyms. He would like help building campaigns and adjusting bids, but he worries about a tool raising a client's budget without his knowledge.

The listing for Meta Ads by Markifact, a plugin in the Claude marketplace, speaks to both points. It describes Markifact's Meta Ads MCP, the part that does the advertising work, as building Facebook and Instagram campaigns, ad sets and ads. According to the listing, it also manages budgets, bids, audiences and creatives, and it pulls reports with breakdowns. On the question of control, the listing states: "Every change waits for your approval." By that account, a new bid or a larger budget for the gym campaign would be held until the buyer approves it.